An inactive CA (certificate authority) on a Claude Enterprise MCP tunnel makes the proxy log `tls handshake failed` for each request, and it has two possible fixes. For a CA of your own that was never added, ask an Owner (Owner or Primary Owner) to add it to the tunnel. For a CA that was revoked or has expired, replace the tunnel's CA. Comparing the CA's fingerprint with **Certificates** on the tunnel's page shows whether the CA is active.